To avoid biasing one another, one team testing Claude Opus 4.6 before launch deliberately held back its early impressions, and it created a dedicated Slack channel for the effort. The same team paired hands-on stress testing with an automated eval platform covering four areas: build quality, bug fixing, codebase understanding and design aesthetics. Anthropic's article of February 9, 2026 described this as the early access approach of bolt.new.